A contract product manager, Aisha, adds a client's spec from Google Docs to a Claude chat. The client revises it daily, so she has been re-adding the file each morning. That habit is unnecessary: a Google Doc added through Claude's Google Drive connector continues to sync with the most up-to-date version in Google Drive.

Her contract ends next month, and the client will remove her from the file. Once Aisha loses access to the document, she won't be able to view its contents in the conversations where it was previously added. Claude removes the document preview. The conversation history is maintained, so her questions and Claude's replies are still there even though the spec itself is no longer viewable.